**Which version and beta value to copy when archiving on Bedrock**

Someone following Anthropic's example for archiving a Claude Managed Agents agent on Amazon Bedrock sets the version to `2026-10-21` and the beta value to `managed-agents-2026-04-01`. The first value travels in the `anthropic-version` header and the second in the `anthropic-beta` header, each of which is optional. The request they accompany is `POST /anthropic/v1/agents/{agent_id}/archive`, the beta Archive Agent endpoint.

```
anthropic-version: 2026-10-21
anthropic-beta: managed-agents-2026-04-01
```